The "REST `429` / `5xx`" row of the fallback matrix in the Zoom plugin's distributed meeting architecture (anthropics/knowledge-work-plugins) covers Zoom REST API calls that return those HTTP status codes. The matrix, a table of failures with a primary response and a fallback for each, says to retry with backoff first. The fallback is to queue the command for delayed retry. The same architecture describes the retry as exponential backoff plus jitter.